"Why does one import work and the next one fail?" A developer of a chess-training app has resolved the pre-release reply type for Claude, but the class holding the switch-on constants isn't found in the same package.

The Claude API Java SDK uses two separate beta-related prefixes, and each has its own job. The shorter one, `com.anthropic.models.beta`, holds `AnthropicBeta`, the beta-flag constants. The longer one, `com.anthropic.models.beta.messages`, holds the types for the beta messages endpoint, which is reached through `client.beta().messages()`. Those include `BetaMessage`, `BetaStopReason` and the beta `MessageCreateParams`.

```java
import com.anthropic.models.beta.AnthropicBeta;
import com.anthropic.models.beta.messages.BetaMessage;
import com.anthropic.models.beta.messages.MessageCreateParams;
```

The failing line had `.messages` in its path. Dropping that segment for `AnthropicBeta`, and keeping it for the endpoint types, fixes the chess app's build.